**AgentCore Gateways and the MCP connector**

AgentCore Gateways take the place of MCP server URLs when Claude Managed Agents (beta) runs on Amazon Bedrock. That is one of two Bedrock differences in the MCP connector, the feature that links agents to Model Context Protocol servers. The second concerns approvals: Bedrock's default permission policy is not the one used on other platforms, where the MCP toolset defaults to `always_ask`.